Key Metrics in the `data-context-extractor` example skill (the `data` plugin, anthropics/knowledge-work-plugins) documents each metric with a definition, an SQL formula, a source and caveats. The GMV (Gross Merchandise Value) entry for the fictional ShopCo also has a time grain: daily, aggregated to weekly or monthly. Its caveat is that GMV includes orders that may later be cancelled or returned. The Net Revenue caveat warns that returns can occur up to 90 days after the order. The formulas for GMV and Net Revenue, in that order, are:

```sql
SUM(order_total_gross)
SUM(order_total_gross - return_amount - discount_amount)
```